**A `configs` entry as a per-tool policy override**

A `configs` entry in a Claude Managed Agents toolset replaces the toolset's default permission policy for the one tool it names. In this definition `default_config` sets `auto`, so the server evaluates each call, while `bash` is switched to `always_ask` and waits for client approval. The two web tools are disabled.

```json
{
  "type": "agent_toolset_20260401",
  "default_config": { "permission_policy": { "type": "auto" } },
  "configs": [
    { "name": "bash", "permission_policy": { "type": "always_ask" } },
    { "name": "web_fetch", "enabled": false },
    { "name": "web_search", "enabled": false }
  ]
}
```